Zero folders is too few and two is too many. Counting the directories between `.claude/skills` and a `SKILL.md` file tells you whether Claude Managed Agents (beta) will find a skill in a GitHub repository mounted on a cloud sandbox session. Dropping the file straight in as `.claude/skills/SKILL.md` leaves it undiscovered, and so does tucking it under an extra layer, as in `.claude/skills/tools/code-review/SKILL.md`. Moving either file into a single named folder at the repository root, following `.claude/skills/<skill-name>/SKILL.md`, makes it discoverable for the next session.